Monthly maintenance at a manufacturing analytics firm includes replacing the token of an MCP tunnel and registering a new CA certificate. An operator does it by hand and wants a scheduled script instead, but the script's existing federated token isn't scoped for the job.

Under Workload Identity Federation, a federation rule's `oauth_scope` decides which Claude API endpoints its minted access token reaches, and anything outside returns HTTP 403. The scope for the MCP tunnels API is `workspace:manage_tunnels`. A token with it can:

- create, list, get, and archive tunnels
- register and archive CA certificates
- reveal and rotate the tunnel token

The operator sets that scope on the rule the script uses. If she creates the rule from the create-tunnel modal window in the Claude Console, the scope is locked to `workspace:manage_tunnels`.